Path traversal, sandboxing and least privilege for a bundled local MCP server are the subjects of `references/local-security.md`, a file treated as mandatory reading for anyone building an MCPB. A complete listing of the `manifest.json` fields lives in a companion file, `references/manifest-schema.md`. Together they are the two reference files that accompany build-mcpb, a skill of the mcp-server-dev plugin in anthropics/claude-plugins-official.